Agentic coding on Claude Sonnet 5.5 has recommended starting settings for effort, `max_tokens`, and streaming. Effort, which controls how much the model thinks, begins at `medium` for well-specified tasks and moves to `high` for harder or longer ones; multistep tool use follows the same effort rule. For agentic coding, `max_tokens` goes to the model's maximum of 128,000, and the response should be streamed.

```json
{"max_tokens": 128000}
```